Matching a tool's output to the request that prompted it relies on an identifier in the Claude Messages API. Claude's `tool_use` block has an `id`, and the reply repeats it. That reply is a `tool_result` block inside a `user` message's content list, appended after an `assistant` message that contains the earlier `response.content`. The field that repeats the identifier is `tool_use_id`, as in this Anthropic Python SDK snippet:

```python
result_block = {
    "type": "tool_result",
    "tool_use_id": tool_use.id,
    "content": "15 degrees Celsius, partly cloudy",
}
messages += [
    {"role": "assistant", "content": response.content},
    {"role": "user", "content": [result_block]},
]
```